**`Command 'git' not found or is in an unsafe location` on Windows**

On Windows, adding a plugin marketplace (a catalog Claude Code installs plugins from) can end in `Failed to clone marketplace repository: Command 'git' not found or is in an unsafe location (current directory)`. Claude Code searches your `PATH` for `git` and won't run a copy that exists only in the current directory. To fix it:

1. Install Git for Windows so that `git` is on your `PATH`.
2. Open a new terminal, which picks up the updated `PATH`.
3. Check that `git --version` prints a version.
4. Repeat the `marketplace add` command.